A 400 that shows up right after a conversation's second summary can mean the harness stacked the new summary alongside the old one. The Claude API rejects any request holding two or more `compaction` blocks, the signed summaries produced by on-demand compaction (beta `compact-2026-09-04`). The correct cycle keeps one block at the very front of each request, sends the `compaction` field on a request beginning with that block when the history needs shrinking again, and afterward sends the newly returned block in place of its predecessor.